A market researcher can see every recorded customer interview when she searches through Claude's Zoom connection, yet each attempt to get a transcript fails. Since the list appears, she assumes her permissions are fine.

The partner-built Zoom plugin's MCP error reference points to a likely cause: her token is missing the scope `cloud_recording:read:content`. A scope is a named permission on the access token, and a token can hold list scope without content scope. In that state recording search and listing work while transcript-capable retrieval fails. The same missing scope is the likely cause when the tool `get_recording_resource` fails on scope.

The fix is to add `cloud_recording:read:content` and mint a new token. For the main Zoom MCP server, the plugin's README has the token exported as `ZOOM_MCP_ACCESS_TOKEN`.